Aiko's due-diligence agent makes many requests per job. Each one stays under its own output ceiling, but the job as a whole sometimes sprawls. She has been summing usage by hand and wants the model itself to know how much is left.

A task budget on the Claude API fits this. It is one allowance of tokens shared by every request in an agent loop, and it counts thinking, tool calls, tool results and text. In contrast, `max_tokens` caps only what the model emits on a single turn.

The budget is a signal, not a guarantee, because it is not deterministically enforced. The model paces its work to the remaining budget, and too tight a budget can make it stop early or skip steps. Aiko should leave room for complete work and keep a stop enforced from outside the model, such as `max_tokens` or a turn cap.